**Questions and Answers: Where Finance Staff Can Work with Claude**

*Which Microsoft apps does Claude for Microsoft 365 cover?*
It runs inside four of them: Excel, PowerPoint, Word, and Outlook. Anthropic says it can read formulas, build and update models, edit slides, write memos, and send briefs, and the user does not need to leave those apps. A sequence that Anthropic describes starts with a model in Excel, turns it into a PowerPoint deck, continues with a memo in Word, and finishes with a morning brief in Outlook.

*Is there a counterpart for teams that use Google's tools?*
Claude for Google Workspace works in Google Docs, Sheets, and Slides. A user opens it from the sidebar and can pull in market data, filings, and internal research straight from their sources.

*What does Anthropic offer for financial advisors?*
Claude for Financial Advisors connects to custodian, portfolio, planning, and CRM (customer relationship management) systems. A plugin handles five areas of work: onboarding, meeting prep, portfolio reviews, proposals, and compliance reviews. Review steps and an audit trail are built into that plugin.

*What happened to Claude Cowork?*
Anthropic announced that "Claude Cowork is now just Claude," with the reason given that users don't have to choose where to get work done. At the time of the announcement, the update was rolling out to Pro, Max, and Ultra plans, with more to follow. Users on a different plan were told that they would be walked through the update in the product.